A team cleaning up history handling in its coding agent has three fixes ready and wants to bundle the production failure policy into the first pull request. The agent uses the Claude API with Claude Fable 5.2, a model with preserved thinking, where editing earlier turns invalidates later `thinking` blocks.

That policy is `prefix_mismatch_behavior`, set to `"error"` (fail the request) or `"drop_block"` (lose the reasoning after the edit and keep serving). It should be its own change, and the last one. The team first lands one diff per cause and replays its test slice of captured conversations after each. Only when the slice shows zero new dropped blocks for every fixed cause, and with explicit approval, does the setting go in. If any measured cause is still unfixed at that point, the production value cannot be `"error"`.